After the Java LSP (Eclipse JDT.LS) plugin has been installed, its Java language server, the Eclipse JDT Language Server, activates automatically when work involves `.java` files. Claude Code then draws on the server while the developer works on Java projects, using it for intelligent code suggestions, for error diagnostics, and for refactoring operations.